**Q: I assumed Opus 4.6, its fast mode and Sonnet 4.6 all shipped in one TypeScript SDK update. My version knows Opus 4.6 but not the rest. What happened?**

They were spread over several releases of the Anthropic TypeScript SDK:

- **0.73.0 (2026-02-05)** added Claude Opus 4.6 and adaptive thinking.
- **0.74.0 (2026-02-07)** enabled fast mode for `claude-opus-4-6`.
- **0.75.0 (2026-02-17)** added `claude-sonnet-4-6`.
- **0.84.0 (2026-04-07)** added `claude-mythos-preview`.

What you describe matches 0.73.0, which had Opus 4.6 but came two days before fast mode was enabled for that model. Version 0.75.0 is the first with all three things you named, and `claude-mythos-preview` did not arrive until 0.84.0.